**Two engineers discuss a key that "still works"**

Priya and Tomas maintain an agent on Claude Managed Agents (beta). Its `limited` cloud sandbox runs a summarizer script that calls the Claude API with a key owned by their own organization, the one that runs the session.

**Tomas:** The script survived the migration and nothing errors. Why touch it?

**Priya:** Those calls bypass our controls. When sandbox code uses a credential from the session's organization, the agent's tool settings, approvals, and budget don't apply to the call. A working call is still one to move out.

**Tomas:** The key isn't in the repository, though. We saved it as a vault credential.

**Priya:** Vault storage doesn't change the answer. A Claude API key from our organization, or from one on our trusted organizations list, should be removed even when a vault holds it.

**Tomas:** So what does the follow-up job contain?

**Priya:** It has two parts. We move out every remaining call that uses our keys or a trusted organization's keys, and we remove the keys themselves wherever they are, vaults included.

**Tomas:** The agent needs that summary during the session.

**Priya:** Then the call goes into a narrow custom tool that our application runs and whose input it checks. Calls whose results the agent doesn't need mid-session can generally run from our own machines, CI, or servers.

**Tomas:** Could a sandbox script replace vault credentials for us along the way?

**Priya:** No. Calls that save vault credentials belong outside the sandbox, and sandbox code shouldn't archive or delete a vault or vault credential to replace it. If that call succeeds, the old credential can't be used again, even when saving the replacement fails.